**Progress updates stop, but the agent keeps working**

Editors at a newspaper log in with their company account and watch a fact-checking agent work through long articles. Since the move from 0.17.0 to 0.20.0, the progress panel sometimes freezes with no error message, although the finished report turns up later.

The cause is token expiry. Self-hosted Claude Managed Agents releases after 0.17.0 began closing an event stream, the live feed of a session's events, 1 minute after the single sign-on token expires. The turn continues on the server, and the client gets no error, so a handler that only watches for failures never fires.

The panel's client should treat a closed stream as a reason to reconnect. It obtains a fresh token, opens the stream again, and lists past events to fill the gap between the two connections.